Tomás, a strategy consultant, is preparing a workshop for a client that is thinking of entering packaging in Spain. He wants a picture of how that industry divides into different kinds of players, which a flat list of names would not give him.

The Grasp plugin for Claude, which supplies deal-work workflows through the Claude marketplace, has a skill for this called `competitive-mapping`. The map shows how an industry in a geography splits into archetypes, meaning characteristic types. The skill's use is conditional. It applies when the user explicitly asks for a competitive map of a market, or when the user chooses one in response to a broad market request. For Tomás the direct route is to say so in plain terms, asking for a competitive map and naming both the industry and the country.